For several days, a data analyst named Noor worked with Claude in one long Slack thread on a sales forecast. Then her team invited an outside consultancy into the channel. Her next mention in the thread returned a notice: "This channel is now shared with another organization through Slack Connect, so this thread's earlier session can't continue here".

The notice comes from Claude Tag, which runs Claude sessions in Slack threads when someone mentions `@Claude`. Slack Connect is how a channel gets shared with another company. Claude was working in Noor's thread before the channel was shared, and that earlier session can't carry on now that it is.

Noor should mention `@Claude` in a new thread. Claude is off by default in Slack Connect channels, so if the new mention gets silence, she can ask her admin to turn it on or use an internal single-workspace channel.